**Which operating system and architecture a Claude Code cloud session uses**

Ubuntu 24.04 on x86_64 is what a Claude Code cloud session runs on, no matter which operating system or CPU your computer has, when it gets a newly created virtual machine holding a clone of your repository and pre-installed common toolchains. That setup describes Anthropic-hosted environments. Where an organization sends sessions to a self-hosted environment, the work happens on the organization's runners, and the runner image determines the available tools.